**When request addresses are not fixed**

If developers call the Claude API from addresses that change or that your organization doesn't control, restricting requests by origin is a poor fit, since any address you miss can be locked out. The fit is good when you are on the first-party Claude API and traffic comes from fixed public IP addresses under your control. In that case an organization admin can set up the organization's IP allowlist, an optional protection for Claude Managed Agents (beta) deployments.